A team that has a feature written up as a GitLab issue and wants a reviewable merge request (MR) from it can ask in a single issue comment: `@claude implement this feature based on the issue description`. In response, Claude studies both the issue and the codebase, puts its changes on a branch, and opens an MR that people then review. The integration behind this is Claude Code GitLab CI/CD, which is in beta and maintained by GitLab. For a comment to start the job, the project needs mention-driven triggers enabled, which are optional.